**Q: Gamma calls itself AI-native, so surely it built a big machine learning team and trained its own models?**

No. Anthropic's customer story says that Gamma, the AI presentation company, considered itself AI-native yet no longer felt sharp pressure to aggressively hire AI specialists onto its 16-person team. Co-founder Jon Noronha put it this way: "One benefit of models like Claude being so good is that we haven't had to build a huge team around AI." He continued, "We've been able to focus more on productizing the experience versus training our own models or even fine-tuning them, because there's already so much we can do." Fine-tuning means further training an existing model for a particular purpose.